**Relative or absolute plugin location (TypeScript Agent SDK)**

Whether a plugin directory may be written relatively depends on when the plugin is loaded. At session start, a value like `"./my-plugin"` is accepted and is interpreted from the directory in the `cwd` option. Once the session is running and `addPlugins` brings the plugin in, only an absolute location works. In both cases the value goes in the `path` field of `SdkPluginConfig`:

```typescript
{ type: "local", path: "/absolute/path/to/plugin" }
```